Claude 3 Haiku became a top-choice model among customers of Clay, a sales outreach platform for RevOps and growth teams, within weeks of Clay adding Claude to its product. Anthropic's Clay case study reports that customers picked Claude 3 Haiku for three jobs: identifying leads, enriching data and generating highly personalized sales messaging.